**I'm joining workspace rate limit entries to our organization-level ones for a dashboard. Which fields work as keys?**

Two fields on each entry returned by the Claude API's beta List Workspace Rate Limits endpoint (`GET /v1/organizations/workspaces/{workspace_id}/rate_limits`) do this job, and both are strings.

`rate_limit_id` holds the `id` of the organization's RateLimit entry that the workspace entry applies to, so match it against the `id` of your organization-level records. `workspace_id` holds the ID of the workspace that the entry applies to, which lets you tell rows apart after collecting results from several workspaces into one table. Both fields sit at the top level of each item in the `data` array, beside `group`, `limits` and `models`.